**Why does io_uring get blocked under srt? I thought the filter was about Unix sockets.**

It is about Unix sockets, and io_uring is blocked to protect that rule. On Linux, the seccomp syscall filter in Anthropic Sandbox Runtime (srt) blocks `socket(AF_UNIX, ...)`, the call that creates a Unix domain socket. It also blocks three more syscalls: `io_uring_setup`, `io_uring_enter` and `io_uring_register`. These three are included because `IORING_OP_SOCKET` on Linux 5.19+ would otherwise bypass the `socket()` rule, so the filter closes that route by denying the io_uring syscalls themselves.